The crm-autopilot skill in Anthropic's Small Business plugin gathers three kinds of context in its deal cleanup example: the deal record itself, email threads from the last 14 days that involve the deal's contacts, and calendar events from that same window. Because the user in the fictional scenario names the deal explicitly, no deal resolution is needed. The skill then sorts the people on recent emails and meetings: Sarah and Ben are on the deal, while Maria Chen is neither on the deal nor in HubSpot.